A team that would rather define an agent than operate one can leave the agent loop to Anthropic. In the default setup, the sandbox and the surrounding infrastructure are Anthropic's to run as well. If the team prefers tools to execute on its own worker, it can select a `self_hosted` environment and still not run the loop itself. This hosted offering on Claude Platform is called Claude Managed Agents.